`web_search_result` is the object that describes one page found by the Claude API's web search tool. After a successful search, the `content` of the `web_search_tool_result` block is a list of these objects. Each has the source page's `url` and `title`, a `page_age` saying when the site was last updated, and `encrypted_content`, which must be passed back in multi-turn conversations.

```json
{
  "type": "web_search_result",
  "url": "https://en.wikipedia.org/wiki/Claude_Shannon",
  "title": "Claude Shannon - Wikipedia",
  "encrypted_content": "EqgfCioIARgBIiQ3YTAwMjY1Mi1mZjM5LTQ1NGUtODgxNC1kNjNjNTk1ZWI3Y...",
  "page_age": "April 30, 2025"
}
```